**Q: I'm new to terminals. I pasted a Claude Code install command on my Windows laptop and got `'bash' is not recognized as the name of a cmdlet`. What did I do wrong?**

You ran a command meant for a different system. The macOS and Linux install command looks like this:

```bash
curl -fsSL https://claude.ai/install.sh | bash
```

If you see `'bash' is not recognized as the name of a cmdlet` or `A parameter cannot be found that matches parameter name 'fsSL'`, switch to the Windows installer command for Claude Code.

Two similar errors point to a mismatch between the command and the shell, the program that interprets what you type: `irm is not recognized` and `The token '&&' is not a valid statement separator`. For those, use the install command written for the shell you have open.